A setting that silently goes missing from a Helm install of the Claude Enterprise MCP tunnel stack may come from a duplicated key. If `values.yaml` has two `gateway` blocks, for example, only the last survives, and Helm says nothing about it. New lines therefore belong under the key that already exists. To see every value that the chart offers, pass the chart address to `helm show values`.